A provider relations analyst is looking at a request with strong clinical notes, but the requesting physician's credentials did not check out early in the review. He asks whether that failure could be forgotten by the time a recommendation is produced. The Intake & Assessment subskill of Anthropic's Prior Authorization Review skill tells Claude to carry it forward. Claude stores validation failure status, namely `provider_verified` and code validity, for use in Step 5. It checks that status against the rules in rubric.md, the skill's configurable decision policy file, and it is told not to ignore provider verification status when calculating the recommendation. Codes are handled the same way: per rubric.md, an invalid ICD-10 or CPT/HCPCS code results in automatic PENDING status to request clarification or a corrected submission.